# Worked example: automating one engineer's week with Claude Code

Priya works in a repository that formats code with `bun run format`. She lists four recurring chores and matches each to a Claude Code feature.

**Chore 1: unformatted code breaks CI.** She asks Claude to add a hook, which is logic that runs deterministically at a point in the agent lifecycle. The result fires after every Write or Edit:

```
"PostToolUse": [
  {
    "matcher": "Write|Edit",
    "hooks": [{ "type": "command", "command": "bun run format || true" }]
  }
]
```

**Chore 2: duplicated code accumulates.** She borrows an idea from the Claude Code team and writes a `/techdebt` command to run at the end of every session and find duplication. It is a custom skill that she has to create, saved as `.claude/skills/techdebt/SKILL.md`. Because slash commands can include inline Bash, she has it pre-compute `git status`, which supplies that information with no extra model call.

**Chore 3: catching up on Monday.** The same team suggests a command that syncs 7 days of Slack, GDrive, Asana and GitHub into one context dump, and she adds it to her list. A colleague on the data side notes a third suggestion: analytics-engineer agents that write dbt models, review code and test in dev.

**Chore 4: PRs wait for reviewers.** When a PR opens, Claude can send out several code review agents, with logic errors, security issues and performance regressions handled as separate concerns, and they post inline comments. Anthropic first built this for its own use, after rising output per engineer made review the bottleneck.